Watching a Claude usage bill and anticipating the moment a rate limit will kick in may seem like separate concerns, but both rest on one unit of measurement. Anthropic's Claude measures usage in tokens, so the token is what counts in either case. Claude Academy teaches the concept in "Tokens: why some inputs cost more than others."